Correcting how a cloud account was classified can mean filing a support request with Anthropic, so work out each account's purpose before you apply for Enterprise Frontier Safeguards, which is in beta. The classification can come up at the moment you link the account in the application. At that point the Verification Portal may ask you to mark it as internal use or customer use.